A small nonprofit runs an event-announcement writer on the Claude API and tells its developer to make it faster without paying any more per announcement. His report template has two result columns, and the same setup keeps landing in both. He suspects a bug.

Nothing is broken. A measured latency search picks the fastest eligible configuration (a model, effort and thinking setting with its other changes) twice: once among those costing no more per task than the current setup, and once among all eligible ones. Eligibility includes sitting within the cost limit per task. When that limit is no higher than today's cost, every eligible configuration already costs no more than the baseline, so both picks draw on the same pool.

One configuration is then both results. He should say so plainly in the report rather than hunt for a second candidate.